A product manager has shipped an AI feature that takes one request and returns one answer, and he is wondering what comes after that. Grafana Labs passed through the same point. Maurice Rochau, its Senior Product Manager, said in Anthropic's Grafana case study that Grafana's AI evolution progressed in stages. It started with traditional methods to forecast and detect outliers, then moved rapidly into generative AI that provided auto-summaries for incidents or explained flame graphs. "These tasks were mostly single prompt, single action, single outcome," Rochau said. The team then recognized that observability challenges required solutions that could combine context with prompts, execute multiple actions and drive various outcomes simultaneously. Grafana Labs went on to build Grafana Assistant, a multi-agent assistant powered by Claude.